Which configuration a new Claude Managed Agents session runs is the caller's choice. To pick up the newest edits to an agent, the caller sends only its ID as a string, such as `"agent_abc123"`. To hold on to a particular version, it sends `{type: "agent", id, version}`. To alter settings for a single session and no other, it sends `{type: "agent_with_overrides", id, version?, ...}`. All three values go in the same required creation field, `agent`.